"I asked it to stop, it said OK, and the job still shows as running." Mei-Ling, a QA tester, filed this bug against an MCP server that generates monthly sales reports. In a second run the job even ended as finished.

Both results are permitted by the MCP Tasks Extension (SEP-2663, created 2026-04-27, Final), which lets a server run a `tools/call` as a task whose status the client reads with `tasks/get`. Cancellation there is eventually consistent, meaning the visible status can lag behind the acknowledgement. After the server acknowledges `tasks/cancel`, the status MAY stay `working` or another non-terminal value. The task MAY also end in a terminal status other than `cancelled`, such as `completed`, if the work finished before cancellation could take effect.

Mei-Ling rewrites her test to check the acknowledgement and accept those outcomes. The SEP records the accepted design, and the current MCP specification governs later changes.